CLI mode of the healthcare documents server, the contracts engine in anthropics/healthcare, runs a single tool call without MCP:

```
node servers/documents/src/index.mjs <tool> '<json-args>'
```

On success the result JSON is printed to stdout; on error the process exits 1 and writes to stderr. Invoking the file with no arguments starts MCP over stdio instead. A second form, `<tool> -`, takes the JSON from stdin, and workers use it to send document text without shell escaping.